**Questions and answers: the data object in an scVI integration**

The answers follow the scRNA-seq integration reference in the scvi-tools skill of Anthropic's bio-research plugin. scVI and scANVI are the two integration models it describes, and `adata` is the AnnData object holding the combined cells.

*Why does each dataset get a batch annotation?*
Single-cell data often shows batch effects, which can stem from different studies, technologies (10x v2 versus v3, for instance), experimental batches, or donors and patients. scVI and scANVI learn one shared latent space that removes these effects and preserves biological variation, and later calls find the batches through `batch_key="batch"`.

*How are the datasets combined?*
Each file is read with `sc.read_h5ad` and given a value in `obs["batch"]`. The objects are then joined with `sc.concat([adata1, adata2], label="batch")`.

*What if the data is already normalized?*
The workflow uses raw counts. When the data has been normalized, the counts are recovered with `adata.raw.to_adata()`. They are then stored in a layer with `adata.layers["counts"] = adata.X.copy()`.

*Are all genes used for training?*
No. Before scVI is trained, the top 2000 highly variable genes are chosen from the counts layer, with batch considered, and the object is cut down to them.

```python
sc.pp.highly_variable_genes(
    adata, n_top_genes=2000, flavor="seurat_v3",
    batch_key="batch", layer="counts"
)
adata = adata[:, adata.var["highly_variable"]].copy()
```

*Is the data object needed again after training?*
It is passed when a saved model is reloaded. Saving uses `model.save("scvi_model/")`, and loading uses `scvi.model.SCVI.load("scvi_model/", adata=adata)`.